**The Claude application is configured in PingOne. How do I say which users get access and finish up?**

Assigning a population is the final step of PingOne single sign-on setup for Claude. Under Populations, assign the user population that should access Claude. Then enable the application and click "Save." The step applies to Claude Team plans, Enterprise plans, and Console organizations alike. It follows creating the application connection, configuring SAML, and, where available, enabling SCIM provisioning. SCIM is limited to Enterprise plans and eligible Console organizations, so a Team plan admin reaches the Populations step directly after the SAML configuration.